So that an attorney can see what an edit did to the post-closing tracker, Claude is told to report three things after every update: a count of updated items, the old and new status of each, and fresh flags. A status line looks like `CON-003 Salesforce: not_started → obtained`. A flag might report a refused consent that may leave a purchase agreement obligation unmet, with a suggestion to consider outside counsel review of an indemnification claim. This summary closes both manual and upload updates in the integration-management skill of Anthropic's corporate-legal plugin.